**Reviewing a pull request that adds a provider secret to our self-hosted Claude Managed Agents settings YAML. The repo is private. Approve or reject?**

Reject it. On a self-hosted Claude Managed Agents server, credentials never go in the YAML settings file, whether that's `compose.config.yaml` on Docker Compose or the Helm chart's `server.config` value on Kubernetes. A private repository doesn't change the rule.

The server has two ways to get a credential. It reads it from an environment variable, or it uses the identity that your cloud provider attaches to the host. Ask the author to remove the secret from the YAML and supply it through one of those routes, leaving the file for settings only.